People who open a tracker, quiz or other custom artifact can be given the ability to use Claude within the page itself. No setup is involved, and the usage counts toward the plan of whoever is using Claude there, like any other message. To turn this on, ask in the conversation to add Claude to the artifact.